A freight company is adding shipment-note summaries to its dispatch tool. The backend runs under a new service account, and the engineer filing the access request has to name exactly which permission that account needs before it can call Claude.

The company uses Claude Models on Google Cloud (Anthropic managed), the Claude API that Anthropic operates and customers reach through a Google Cloud project. Access control there is Google Cloud IAM. The identity making the calls needs the role `roles/claude.user` on the project.

That requirement follows whichever identity Application Default Credentials supplies to the SDK client. In production, this is the attached service account. On a laptop, it is the identity that signed in with `gcloud auth application-default login`, so the engineer requests `roles/claude.user` for that identity as well. Google's own roles for Vertex AI belong to a different offering.